Helen is a partner at a small accounting firm that posts weekly on its LinkedIn company page. She wants to know whether the audience is growing and whether the people following come from the industries the firm serves, such as construction and hospitality.

The `linkedin-pages` skill in the Windsor.ai for Local Business plugin, found in the Claude marketplace, addresses both questions. It covers organic LinkedIn company pages through Windsor.ai. The measures include follower growth, page views, post impressions, clicks, reactions, comments, shares and engagement rate. It also offers follower and visitor breakdowns by industry. Follower growth tells Helen whether the audience is expanding, the industry breakdown shows where followers and visitors work, and engagement rate, clicks and shares show how the weekly posts are received.